# Printing a gateway proxy header as JSON

To supply the token header that a proxy ahead of a Claude apps gateway expects, write a small executable that outputs JSON holding the header name and its value, and put it on every developer machine. In the sample below, swap `get-workspace-token` for your own token-issuing command:

```bash
#!/bin/sh
token=$(get-workspace-token) || exit 1
printf '{"X-Workspace-Token": "%s"}\n' "$token"
```

With the file at a path such as `/usr/local/bin/gateway-headers.sh`, it becomes the script that the Claude Code setting `customHeadersHelper` points to, a key that needs v2.1.341 or newer.